**`pull_request_target` and MCP Registry publishing**

`pull_request_target` is a GitHub Actions trigger that runs with your secrets in the context of the base repository. Never publish to the MCP Registry (currently in preview) from such a workflow if it checks out the pull request's head code: an untrusted fork PR could exfiltrate the registry token. Environment branch rules do not block this attack, since the ref is still your base branch. Only required reviewers on the environment guard against it.